A recruiter helping plan hires in a new country assumes a headcount is enough, and he worries that he cannot answer several questions about the project. The intake of the `international-expansion` skill, in the employment-legal plugin of Anthropic's claude-for-legal repository, speaks to both points.

On roles, the intake asks what jobs are being filled and explains why: "Job function matters — a sales rep closing deals creates different legal exposure than an engineer writing code." The recruiter should therefore name the roles, not only the number of people. On missing information, the intake opens by asking the user to answer what they can, because "gaps in the answers are themselves useful data." If he does not know whether tax or finance has been looped in yet, he can leave that answer open.